Product photos hosted online can't be handed to a Bedrock-based agent as links. The application has to fetch each photo, encode it as base64, and send the encoded data. Any Claude model can serve in that agent, since model choice is unrestricted for image input. This is how vision works in Claude Managed Agents on Amazon Bedrock: available for all models, limited to base64 sources.